Tomasz, an IT administrator at a publishing house, has an Admin API key for his Claude organization. He writes a script that uses the key to fetch his organization's bot accounts, and the request isn't accepted.

The credential is the problem. List Service Accounts (`GET /v1/organizations/service_accounts`), in the Claude API's beta organization API, does not accept Admin API keys. It requires an OAuth access token that carries the `org:admin` scope.

There are two ways to get such a token. Tomasz can log in from the command line and ask for the scope:

```bash
ant auth login --scope org:admin
```

The token can also come from a workload identity federation (WIF) rule. Whichever route he takes, he sends the token in place of the Admin API key, as the bearer value in the header `Authorization: Bearer <token>`.